**The `base64` source for a PDF `document` block**

A `document` content block whose source type is `base64` carries a PDF inside a Claude Messages API request. Its source has three fields: `type` set to `"base64"`, `media_type` set to `"application/pdf"`, and `data` holding the encoded file. A `text` block with the question comes next. In this Python content list, `pdf_data` is the base64 string:

```python
content = [
    {"type": "document", "source": {"type": "base64", "media_type": "application/pdf", "data": pdf_data}},
    {"type": "text", "text": "What are the key findings in this document?"},
]
```